One sandbox per Claude Managed Agents session, started from a webhook, can run either SDK's worker depending on the provider. For the TypeScript SDK worker, a Vercel Function launches a Vercel Sandbox, as shown in `vercel/`. The Python SDK worker appears twice: a FastAPI app launches Daytona sandboxes in `daytona/`, and a Modal app launches Modal Sandboxes in `modal/`, where each session also gets its own Volume at `/workspace`. All three demos belong to the self-hosted sandboxes directory of Anthropic's claude-quickstarts repository.